**Where in an agent loop is it unsafe to run compaction? Mine checks context size after every response from Claude Opus 5.5.**

The unsafe spot is the middle of a tool round, meaning the model has returned a `tool_use` block and you haven't yet sent the matching `tool_result`. Checking after every response will sometimes land exactly there.

Claude Opus 5.5 uses preserved thinking, where the Claude API verifies replayed `thinking` blocks against the conversation that produced them. An assistant turn whose `tool_use` is still waiting on its `tool_result` has to go back to the API with its thinking intact. Never compact at that point. Run the tool, return the `tool_result` along with the untouched assistant turn, and defer the compaction until the round has finished.